Size `max_tokens` between two bounds when Claude Sonnet 5.5 handles a reasoning task with structured outputs. The floor is enough room for the thinking plus the JSON, as thinking counts toward the limit. The ceiling is whatever you're willing to spend on a single attempt. That upper bound matters because at `low` and `medium` effort the model occasionally goes on thinking until it reaches the limit, something that almost never happens at `high` or above.